# Checklist: adding a provider and contracted rates to a Claude apps gateway

Use this list when a Claude apps gateway gains a new upstream, meaning a provider that serves inference. All file edits are in `gateway.yaml`.

- [ ] **The upstream has its provider's keys.** `anthropic` uses `auth.api_key`. `bedrock` uses `region` with `auth: {}`, and `mantle` adds a `models` list to those. `anthropicAws` uses `region`, `workspace_id` and `auth.api_key`. `vertex` uses `region`, `project_id` and `auth: {}`. `foundry` uses `resource` with `auth: { use_azure_ad: true }`.
- [ ] **The model entry maps the new upstream.** Beside `id` and `label`, `upstream_model` holds one ID per upstream. Claude Opus 4.8 is `claude-opus-4-8` on anthropic, anthropicAws and vertex, `us.anthropic.claude-opus-4-8` on bedrock, and `anthropic.claude-opus-4-8` on mantle. On foundry you enter your own deployment name.

```yaml
upstreams:
  - provider: vertex
    region: us-east5
    project_id: example-prod
    auth: {}

models:
  - id: claude-opus-4-8
    label: Claude Opus 4.8
    upstream_model:
      vertex: claude-opus-4-8
```

- [ ] **Contracted rates are entered.** To meter at your rates in place of USD list price, use `pricing`, with a `multiplier` and `overrides` entries that name `upstream`, `model`, `input`, `output`, `cache_read` and `cache_write`.
- [ ] **The prerequisite for `pricing` exists.** It requires an `admin:` block or a `managed:` policy. With `managed:`, signed-in clients receive the same rates.
- [ ] **Spend limits are enabled if you want them.** The `admin` block (`write_keys` and `read_keys` as `{ id, key }` entries, `admin_groups`, `blocked_message`) enables per-developer enforcement on `/v1/messages` and the `/v1/organizations/spend_limits` endpoint that mirrors the Anthropic Admin API. Omitting it disables both.
- [ ] **Caps are set through the admin API.** The file doesn't hold them.